# Questions and Answers: The Nansen Plugin for Claude

**What can a user ask, and where do the answers come from?**
According to the plugin's Claude marketplace listing, a user can ask about a token, a wallet or the activity of Smart Money, a group of market participants that Nansen tracks. Claude answers with live Nansen onchain data.

**Which blockchains are covered?**
Coverage extends across major chains. Seven are named as included: Ethereum, Solana, Base, Arbitrum, BNB Chain, Hyperliquid and Bitcoin.

**Can it find tokens that the user has not named?**
Yes. The plugin screens for opportunities and discovers tokens by market, flow, sector, age and trader filters.

**How does screening differ on Hyperliquid?**
Hyperliquid perps, short for perpetual futures, can be screened by open interest, funding and netflow.

**Which tools retrieve the data?**
Thirteen read-only data tools do, and they use Nansen API credits. In alphabetical order they are:

1. `address_counterparties`
2. `address_portfolio`
3. `address_related_addresses`
4. `general_search`
5. `smart_traders_and_funds_token_balances`
6. `token_current_top_holders`
7. `token_discovery_screener`
8. `token_info`
9. `token_ohlcv`
10. `token_quant_scores`
11. `token_recent_flows_summary`
12. `token_who_bought_sold`
13. `wallet_pnl_summary`

**Do any tools work without using credits?**
The three feedback tools are free. Their names are `get_feedback_preferences`, `get_feedback` and `submit_feedback`.

**Can the feedback tools act on a user's assets?**
No. The listing states that the three feedback tools cannot trade or move funds.